**`api_docs` and `execute_code`**

Two tool names, `api_docs` and `execute_code`, make up the full tool list of a financial data connector on the Claude marketplace. Both are written in lowercase with an underscore. They belong to Fiscal.ai, the connector whose listing says it gives access to institutional-grade financial data directly within Claude, so a user who adds Fiscal.ai to Claude gets this pair of tools.